Before upgrading a tool that drafts answers to physics homework questions, a developer builds a comparison table. Each row pairs Claude Sonnet 4.6 and Claude Sonnet 5 at settings with the same name, `high` against `high`, on the assumption that this is a fair test.

Identical names don't mean identical intelligence across the two models. Effort is the parameter that trades capability against token spend, and a rough mapping applies when migrating. Claude Sonnet 5 at `medium` is comparable in intelligence to Claude Sonnet 4.6 at `high`. Claude Sonnet 5 at `high` is comparable to Claude Sonnet 4.6 at `max`.

If the tool ran well at `high` on Claude Sonnet 4.6, then `medium` is its approximate counterpart on Claude Sonnet 5. For the benchmark itself, the developer should pair runs by observed thinking length, meaning how much each model actually thinks, and not by effort name.